**Sharing a connector-backed artifact**

A connector-backed Claude Code artifact, a claude.ai page that pulls data through MCP connectors when viewed, can be shared within your organization or publicly, as your plan and organization settings allow. Connector calls don't run for two kinds of viewer: one who opens the public link without signing in to claude.ai, and one from outside your organization. Either viewer sees the page without its live sections. Connector calls require Claude Code v2.1.209 or later and a Pro, Max, Ultra, Team, or Enterprise plan.